**Is archiving just another update?**

*I've always treated archive as a status change, so on Claude Platform on AWS I gave our cleanup role `UpdateWorkspace` and `UpdateAgent`. That should let it archive both, right?*

It won't. Archiving goes through a dedicated `POST .../{id}/archive` route, and that route maps to its own AWS IAM action:

```text
POST /v1/organizations/workspaces/{id}/archive  ArchiveWorkspace
POST /v1/agents/{id}/archive                    ArchiveAgent
```

Grant `aws-external-anthropic:ArchiveWorkspace` to archive workspaces and `aws-external-anthropic:ArchiveAgent` to archive Claude Managed Agents agents. The two also differ in CloudTrail. `ArchiveWorkspace` is a Management event, since workspace actions are organization-scoped control-plane operations. `ArchiveAgent` is a Data event, like the other actions on `/v1/agents` routes.